One paragraph summarizing how a matter resolved, plus a pointer to the final entry in `history.md` for the detail, is all the prose that goes into `matter.md` at closure. A divider and a dated heading sit above that text:

```markdown
---

## Closed [YYYY-MM-DD]

[Resolution summary in one paragraph. Pointer to the final history entry for detail.]
```

Here `matter.md` is the per-matter file holding the intake context, and `history.md` is the matter's history file. The template belongs to the `matter-close` skill, found in the litigation-legal plugin of the claude-for-legal repository that Anthropic publishes on GitHub.